Lydia Hallie's article "Choosing a Claude model and effort level in Claude Code," dated July 7, 2026, takes up an expectation Claude Code users may have: that a larger model such as Claude Fable 5 gives smarter output than Claude Sonnet. The article calls this assumption accurate. Its stated basis is that Anthropic's largest models are more capable according to industry-standard benchmarks.